**A stopwatch that kept ticking while nothing ran**

A literature-review tool for chemists shows how long each review has been working. During a spending pause the timer ran all weekend, because the code only knew when a review began.

Each review is a dynamic workflow run inside a multiagent Claude Managed Agents session, and runs announce budget pauses themselves. Every run that the session's budget pauses emits `workflow_run.status_idle`, and the same run emits `workflow_run.status_running` when it resumes. The tool can stop the timer on the first event and restart it on the second. The resume follows a budget update, either to a value above the consumed list cost or to `"budget": null`; no event sent to the session brings it about. To confirm that the budget caused the pause, check for `stop_reason: budget_reached` on `session.status_idle`.